**Q: My request for a full DCF spreadsheet using Claude Skills has been running for over a minute. I expected a few seconds. Is it stuck?**

A wait of that length is within the expected range. The Claude Cookbook notebook "Building custom Skills for Claude" (October 15, 2025) notes that generating a complex financial model may take 1-2 minutes. It prints that note just before its Python call to `client.beta.messages.create(...)`, which combines the Financial Modeling Suite custom skill, Anthropic's pre-built `xlsx` skill and the code execution tool, with `claude-sonnet-5-5` as the notebook's default model. That request asks for a whole discounted cash flow workbook, with revenue projections, free cash flows, terminal value, an enterprise-to-equity bridge and a sensitivity table.